**My dashboard shows a nonsense date in the "expires" column for some Claude Files API files. Go backend, using `client.Files`. Is the metadata corrupt?**

Most likely the metadata is fine and those files simply have no expiry. The Claude API Go SDK represents that case by leaving `ExpiresAt` as the zero `time.Time`, and formatting a zero time like a real timestamp produces an odd-looking date. Test for it before you display the value:

```go
if meta.ExpiresAt.IsZero() {
    fmt.Println(meta.ID, "no expiry")
} else {
    fmt.Println(meta.ID, meta.ExpiresAt)
}
```

Here `meta` is the file metadata returned by `client.Files.Upload`. A file uploaded with `ExpiresInSeconds` in `anthropic.FileUploadParams` carries an actual expiry time in that field. Call `client.Files` with no beta header, which needs SDK 1.65.0 or later.